**Q: Our team cares a lot about evals. For a Claude API application, which design is easier to test: fixed steps or letting Claude decide?**

Fixed steps are far easier. That design is called a workflow, a predefined series of calls to Claude, and you can evaluate and test it readily because you know each exact step it takes.

Letting Claude decide is the agent approach, where Claude gets basic tools and forms its own plan for using them. Agents are more challenging to instrument, test and evaluate, because you often don't know what series of steps the agent will execute. If your task follows a sequence that you can describe ahead of time, a workflow gives your evaluation work known steps to check.